Strangers can't browse an Anthropic list of shared Claude chats, because no directory or sitemap of them is published, and they can't guess an address, because each one is long and random. They can still get in if the address appears on a blog, social feed, forum, or other public site, whether the sharer or a recipient posted it. That is the exposure that comes with a public link, available on Free, Pro, Max, and Ultra plans.